`claude plugin update <plugin>` is the Claude Code shell command that moves a plugin to the latest version its marketplace offers. Run without `--scope`, it picks the most specific scope where the plugin is installed for your current project, checking local, then project, then user, then managed. Versions before v2.1.281 assumed `user` instead, so a plugin installed only at project or local scope produced the error `Plugin "<name>" is not installed at scope user`. On those older versions, pass `--scope` yourself:

```bash
claude plugin update formatter@my-marketplace --scope project
```